Timing decides the outcome when two callers edit one Claude Tag setting or one Bundle's instructions through the beta Claude Tag API (Claude Enterprise organizations only). If the edits are sequential, the second overwrites the first: the last write wins, and there is no precondition to make a write depend on the value you read. If the other edit lands while your request is still in progress, your request can fail with a `409` conflict error.